**Q: I keep seeing "Gate 2" and "Gate 3" mentioned in the claude-for-manufacturing quoting flow. How many gates are there, and where does each one fall?**

Chain 1 of the claude-for-manufacturing plugin, the chain from RFQ to quote, has four gates, each tied to a numbered step:

1. **Gate 1, step 4:** sending the open questions to the customer.
2. **Gate 2, step 5:** the estimator confirming bid or no-bid.
3. **Gate 3, step 8:** confirming the design, the tolerance reading and the operation list.
4. **Gate 4, step 11:** releasing the quote.

The worked example in the plugin's intake form contract shows an inquiry waiting at the first of them:

```yaml
paused_at_step: 4
waiting_on: "estimator: Gate 1, send the open questions"
gates_passed: []
```